**Finding information versus reading a specified page**

Two web-related needs map to two different Claude API tools. Pulling in the complete content of a particular webpage or PDF document is the job of the web fetch tool (`web_fetch`). Looking for information past the model's knowledge cutoff, with citations to its sources, is the job of the web search tool (`web_search`). Anthropic's infrastructure executes both, so your application contains no handler for them. Tools that work this way are called server tools.